Context injection, the act of supplying an agent with information for its work, remains the developer's job in Claude Managed Agents (beta). Three routes are available. One is the system prompt, which is set on the agent definition. Another is file resources. The last is skills. Although the session takes over storing conversation history after a migration from a Messages API loop, the choice of what context to provide through these routes stays with you.